**Q: I expected `order_by=message_count` to give me a ranking of our busiest chat projects. Why the 400?**

Get Chat Project Usage (`GET /v1/organizations/analytics/apps/chat/projects`, a Claude Enterprise endpoint needing `read:analytics`) sorts on a single field. `order_by` accepts only `project_id`, which is already the default, and any other value is rejected with 400. The direction is set with `order`: `asc`, the default for project ID, or `desc`. To rank by message volume, fetch the rows and sort them in your own code.

A second cause of 400 catches people too. If the request contains `group_by[]`, or a filter on `rbac_group_id` or `user_id`, you cannot send `order_by`, nor `order` on its own.